A contractor picks up a job-board project that ranks openings against résumés by meaning. The previous developer left a key issued by the Voyage AI platform itself. Current setup instructions for Voyage AI embeddings, the text vectors that power this matching, talk about model API keys from MongoDB Atlas and the host `ai.mongodb.com`. The contractor is unsure which instructions apply to the inherited key.

Where the key came from decides the path. Model API keys created in Atlas work with `ai.mongodb.com`, apart from geography-scoped keys, which use their geography's endpoint. For a developer holding a key from the Voyage AI platform instead, MongoDB documents a migration in the tutorial "Migrate your applications to use the Atlas Embedding and Reranking API":

```text
https://www.mongodb.com/docs/voyageai/tutorials/migrate-to-atlas/
```

That tutorial is the contractor's starting point. Voyage AI is one embeddings provider for Claude developers, as Anthropic has no embedding model.